**I'm new to this admin role. To hook the Claude Code command-line tool up to Claude for Government, do I configure things in the portal or on the laptops?**

Both, and each place has its own job. On the device side, every macOS, Windows, or Linux machine needs Claude Code managed settings, meaning administrator-deployed settings that a user's own values for the same keys cannot override. Those settings send users to your agency's Claude for Government sign-in. On the portal side, the organization's Claude Code settings are set on the **Config** page.

The split matters because the organization's settings reach Claude Code only after a user has signed in. The device settings are what get the user to the right sign-in in the first place. Claude Code is in early access in Claude for Government, and access is requested through your Anthropic representative.